**What happens when Claude Code delegates to a subagent**

Delegation to a subagent in Claude Code has three parts. First, Claude Code spins up a separate context window, a working space distinct from that of the main conversation. Next, the inputs for the task flow into that window. Finally, a summary comes back to the main conversation. The subagent is the isolated assistant that does the task inside the separate window.